**Q: Which Claude models did Nevis pick for its advisor platform, and what tipped the decision?**

Nevis, an AI platform for wealth management, selected two models: Claude Opus 4.5 and Claude Haiku 4.5. It found that they consistently delivered the best combination of accuracy, speed and reliability for financial services. Its testing pointed to two differences from comparable models. Claude showed materially lower hallucination rates, meaning it made up false content less often, and it adhered more tightly to complex, multi-step instructions. Anthropic's case study calls qualities like these non-negotiable for Nevis, because the platform handles sensitive client data and produces work that advisors rely on to manage millions of dollars.